A market researcher hands Claude a summary job and then has second thoughts. He worded the request loosely, and he does not want to find out only at the end that it was misread.

During a Claude Cowork task, Claude walks through what it is doing at each step and surfaces its reasoning so that the user can follow along. The researcher can read those steps as they appear and judge whether the work matches what he meant. If it is heading in the wrong direction, he can jump in mid-task and course-correct, without waiting for the task to finish. Watching is his choice. Claude Cowork lets him watch it work or step away while the task is underway.